A leaked tunnel credential, such as an exposed connect token, changes the order of work on a Claude Enterprise MCP tunnel. Respond to the leak before anything else: expiry tracking, renewal checks, configuration changes, and upgrade reading all wait. Research preview tunnels get no exception. Although they have their own upgrade guidance to read first in normal circumstances, a leak still outranks it.